A finance analyst is handed a revenue chart before a budget meeting, and one bar looks higher than he expected. He will not repeat the figure to the director until he knows how it was calculated. The chart comes from Claude Dashboards, the feature Anthropic announced in beta on October 8, 2026, in which Claude builds a dashboard from a plain-language question about data on a platform such as Databricks or Amazon Redshift. Each chart in such a dashboard shows the query behind it, meaning the request that pulls the numbers from the data. The analyst reads the query shown for the revenue chart and compares it with the calculation he had in mind. Every other chart on the dashboard shows its own query as well, so he can check those the same way.